**Q: To download a legal hold matter's files in Zoom Team Chat, I assume I POST to the files endpoint. Is that how it works?**

No, the download is a `GET`, and it has its own path. The Team Chat reference in the partner-built Zoom plugin for Claude lists two file operations for a legal hold matter in the Zoom Team Chat API:

```
GET /chat/legalhold/matters/{matterId}/files
GET /chat/legalhold/matters/{matterId}/files/download
```

The first lists the legal hold files for the given matter, under the operation ID `listLegalHoldFiles`. The second adds `/download` to the path and downloads the legal hold files for that matter, under the operation ID `downloadLegalHoldFiles`. In both calls, `{matterId}` identifies the matter.